Free-tier users of a resume-review app must not run up large bills, so the developer sets a spending ceiling per session and treats it as an instant cutoff.

Session budgets in Claude Managed Agents (beta, header `managed-agents-2026-04-01`) fit, but with async tools the cap isn't a hard stop. The amount is in cents, so "500" is $5. At the cap, new calls don't run. Scripts that are already open and their open calls can continue, adding to the list cost until they end, and a call the developer allows at the cap still runs. He should leave headroom for that work.

One exception involves MCP Tasks, which are long-running calls on an MCP server. If they are the only calls running on a thread, the server cancels them, ends their scripts and closes those scripts' open calls, even calls waiting on the developer.